Reading, changing and removing a Zoom meeting's survey each correspond to their own OAuth scope, and each scope comes in three forms: plain, `:admin` and `:master`. The partner-built Zoom plugin for Claude records them as follows:

```
meeting:read:survey      meeting:read:survey:admin      meeting:read:survey:master
meeting:update:survey    meeting:update:survey:admin    meeting:update:survey:master
meeting:delete:survey    meeting:delete:survey:admin    meeting:delete:survey:master
```

These rows are the meeting survey endpoints, grouped under Surveys in the plugin's granular scopes reference in anthropics/knowledge-work-plugins.